One error code is shared by two groups when an addition to a Claude Tag Bundle is refused over a customer-managed encryption key (CMEK). Organizations that are approved for a key, or where Anthropic cannot rule one out, see it with status `400`, and organizations that really use a key can see it too. Key users may instead receive `400` `cmek_operation_unsupported` or `403` `compliance_configuration_restricted`. The shared code in the Claude Tag API, a beta for Claude Enterprise organizations only, is `cmek_not_ruled_out`, so it alone doesn't show which group you're in.